**Troubleshooting: Claude and Apple Notes**

**Claude isn't saving anything to the Notes app.**
Check where Claude is running. The Notes connector, "Read and Write Apple Notes", is a desktop extension. It runs in the Claude desktop app on a Mac and works with the Apple Notes app on that computer. If the desktop app isn't installed, install it first. Then go to Settings > Connectors > Browse connectors > Desktop extensions and connect the extension. With the connection in place, Claude can save content directly, so downloading a file or pasting text manually isn't needed.

**The note is on the Mac but not on the iPhone.**
The extension writes to Apple Notes on the Mac. The note shows up on the iPhone when Apple Notes is syncing over iCloud, so confirm that this syncing is in place.

**The note is hard to read on a phone.**
Apple Notes needs a different structure than a normal file output. State the formatting in the prompt and ask Claude for three things:

- HTML `<br>` tags for spacing between lines and sections
- abbreviations, to keep the text brief
- priority for quick-reference information

One wording that covers all three:

```text
Format for Apple Notes on my phone. Use HTML <br> tags in order to create
natural line breaks. Use abbreviations and keep it scannable - clear
headers, quick reference info only, cut verbose explanations. Optimize
for mobile, not desktop.
```

If the note holds an exercise routine that Claude researched, show it to a doctor or physical therapist before starting, since the research is not a substitute for medical advice.